Which key encrypts an object in your bucket depends on the type of data. Take a Claude Platform workspace with customer-owned storage and a customer-managed key (CMEK) attached. It has two keys: the CMEK, and the key created with the bucket. For two data types in the bucket, only the second one does the encrypting and the CMEK plays no part. Those types are Transcripts and Safety Cases.